# How Claude Code recovers from upstream rejections behind an LLM gateway

An LLM gateway sits between Claude Code and the upstream service that runs the model. The upstream does not always accept every capability that Claude Code requests. It may refuse a thinking type, a mid-conversation system message, a thinking signature, the advisor tool, the effort setting or context management. In these cases Claude Code can retry on its own, with the rejected part removed or changed.

The advisor tool shows the mechanism. If the gateway or its upstream treats the advisor entry in `tools` as an unrecognized tool type, it answers with a `400` or `422` whose message names the type after `Input tag`:

```text
Input tag 'advisor_20260301'
```

Claude Code recognizes that wording, then retries once without the tool entry and without its `anthropic-beta` value. Later requests leave both out. Versions before v2.1.280 did not retry this rejection.

Recognition depends on the text of the error, and most of the retry logic works the same way. For that reason a gateway should forward error response bodies unmodified. Keeping the status code is not enough: a gateway that wraps upstream errors in its own envelope breaks the recovery path even when the `400` survives.

One exception exists. An envelope keeps recovery working when its message carries a stable `capability_rejected:` token. Claude apps gateway, Anthropic's self-hosted gateway, takes this approach. It substitutes those tokens for cloud providers' error wording, for example:

```text
capability_rejected: prompt_too_long
```

Claude Code then recognizes the error from the token instead of the provider's phrasing.